Hannah's recruiting software sends résumés to Claude and needs the name, skills and years of experience back in a form that her code can parse. Her workaround is a fragile set of regular expressions that picks values out of prose.

The Claude Cookbook shows two ways to get structured JSON from Claude. The first is tool use, the capability that lets Claude call functions a developer defines. "Extracting structured JSON using Claude and tool use" (April 2024) applies it to extract JSON data from various inputs. The second relies on the prompt: "Prompting Claude for 'JSON mode'" (March 2024) gets reliable JSON output through prompting techniques, without constrained sampling.

Alex Albert wrote both recipes. Hannah follows the April one to extract the fields through a tool, or the March one to get JSON by changing how she prompts.